**Our Claude Tag setup keeps figuring out better ways to query our tools while it works in channels, and then that knowledge just sits in old threads. Is there any way to let it improve its own instructions?**

Yes. Keep your organization's skills (the instruction sets that teach Claude a tool or process) in a git repository with auto-sync turned on, and grant Claude write access to that repository. Claude Tag can then open pull requests that improve its own skills based on what it learns working in your channels.

A person reviews each pull request. Once it's merged, every channel picks up the update. Claude doesn't open these pull requests unprompted, so someone needs to ask for one.